**Comparison: Checking a Word File as Text or as Images**

Claude has two ways to inspect a .docx file under the docx skill of the resume-generator demo in anthropics/claude-agent-sdk-demos. One yields searchable markdown, and the other yields page images.

**The text route** closes the skill's redlining (tracked changes) workflow. It takes one conversion:

```bash
pandoc --track-changes=all reviewed-document.docx -o verification.md
```

Claude then greps `verification.md`. A search for the original phrase should return nothing, while a search for the replacement phrase should find it. The check also covers whether any unintended changes slipped in. Its tool is pandoc, the text extraction dependency, installed with `sudo apt-get install pandoc`.

**The image route** serves visual analysis and takes two conversions, DOCX to PDF and then PDF to JPEG:

```bash
soffice --headless --convert-to pdf document.docx
pdftoppm -jpeg -r 150 document.pdf page
```

The result is a series of files such as `page-1.jpg` and `page-2.jpg`, whose names begin with the prefix given last. Here `-r 150` fixes the resolution at 150 DPI, and swapping `-jpeg` for `-png` gives PNG files. Adding `-f` and `-l` limits the range, and this command converts only pages 2-5:

```bash
pdftoppm -jpeg -r 150 -f 2 -l 5 document.pdf page
```

This route needs LibreOffice for the PDF (`sudo apt-get install libreoffice`) and Poppler for `pdftoppm` (`sudo apt-get install poppler-utils`).

The skill's two remaining dependencies are listed for other purposes: docx (`npm install -g docx`) creates new documents, and defusedxml (`pip install defusedxml`) provides secure XML parsing.